Does an adaptive thinking config need converting to a union type before it goes on a Claude API request in Java? It does not. Build the config and hand it straight to the request builder, because the Java SDK provides the overload `.thinking(ThinkingConfigAdaptive)`. Adaptive thinking lets Claude 4.6+ models pick their own amount of reasoning, and the class is imported from `com.anthropic.models.messages`.

```java
import com.anthropic.models.messages.ThinkingConfigAdaptive;

// on MessageCreateParams.builder():
.thinking(ThinkingConfigAdaptive.builder().build())
```